**We're updating Claude Desktop on 3P to 20.3155.0 on devices that can't run the virtual machine. What changes, and will missed scheduled tasks all fire at once?**

They won't. After the update, a user's existing scheduled tasks on such a device begin running at their next scheduled time. The app skips the runs they missed beforehand and turns off any one-time task whose time is already past. Before 20.3155.0, Claude Desktop on third-party (3P) runs no tasks on these devices, and with Unified Claude on, a message sent from the home screen opens a Chat conversation. The exception is Windows devices where the app learns of the problem only when the virtual machine fails to start: tasks start there in every version, and their shell commands fail.